Resetting a sampling value to its default doesn't reliably clear a 400 error on Claude Sonnet 5.6. That works only on API versions earlier than `2026-10-21`, which reject non-default values and the pairing of `temperature` with `top_p`. Otherwise the model refuses any request body that contains one of these fields. For code coming from Claude Haiku 4.5, Sonnet 4, Sonnet 4.5 or Sonnet 4.6, the fix is to express the desired behavior in the prompt and remove `temperature`, `top_p` and `top_k` entirely.